Signature checks on Lucía's notification receiver worked for months. Then a teammate applied a Terraform change that replaced the organization's notification address, and the key she had saved stopped matching incoming requests.

The Anthropic Terraform provider (public beta) explains this in its documentation for `anthropic_beta_organization_webhook`. An organization webhook endpoint is an HTTPS URL, belonging to the organization, that receives a signed request for each subscribed event. A replacement creates a new endpoint, and the new endpoint has a new signing secret. The value Lucía stored belongs to the old endpoint. Terraform does not store the secret, so it has to be regenerated again after every replacement. She makes this API call with the new resource's `id` and stores what it returns:

```
POST /v1/organizations/webhooks/{webhook_endpoint_id}/regenerate_signing_secret
```